**Q: Claude tried to list a directory resource on my MCP server and got an empty `resources` array, though the folder has files. TypeScript Agent SDK. Is my server broken?**

Read the `error` field first. Directory listing isn't enabled in every session, and when it's off the call returns an empty `resources` list with an `error` saying that directory listing isn't enabled.

The tool is named `ReadMcpResourceDirTool`, while its input type is `ReadMcpResourceDirInput`:

```typescript
type ReadMcpResourceDirInput = {
  server: string;
  uri: string;
};
```

It is usable only against an MCP (Model Context Protocol) server that has declared support for directory listing, so confirm that yours does. The listing isn't recursive: it returns only the direct children of the directory resource.